Workload Identity Federation, or WIF, is what non-interactive workloads use to mint an access token with the `org:admin` scope for Claude Platform's Admin API, the programmatic interface for managing an organization. CI jobs are the typical case. WIF takes the place of the interactive `ant auth login` sign-in for these workloads. The role that a service account needs for the token is covered under "Permission boundaries" in the WIF reference.